A developer at a language tutoring startup tries to register a URL for organization event notifications, and every call to `/v1/organizations/webhooks` comes back `404`. She suspects a typo in the path.

Access may be the cause. Organization webhooks, a beta feature on the Claude API, must be turned on for the organization, and requests return a `404` without them. Go through these cases in order and stop at the first one that fits:

1. The organization has HIPAA readiness enabled. It can't use organization webhooks.
2. The organization can use customer-managed encryption keys. It already has organization webhooks.
3. Any other organization must contact its Anthropic account team to request access. This includes one that has only customer-owned storage.

The tutoring startup matches neither of the first two cases, so her next step is a request to the account team.